## Content capture

**Content capture** in the Enterprise Admin Console decides which content Claude Code in the terminal includes in the OpenTelemetry data that it sends to the organization's collector. The choices are prompts, responses, tool details, tool content, and raw API bodies, and each goes only if an administrator selects it. Two selections carry more than their names suggest. Selecting prompts also sends responses. Raw API bodies hold full requests and responses, so they include prompts, responses, and tool content even when those items aren't selected.